# Questions and answers on redlining in the docx skill

The docx skill is a set of instructions for Claude in Anthropic's claude-agent-sdk-demos repository on GitHub. Its "Redlining workflow" makes edits to a Word document as tracked changes.

**When does redlining apply?**
The skill's decision tree makes it required for legal, academic, business or government documents. For a document that belongs to someone else, it is the recommended default. Simple changes to one's own document go through the "Basic OOXML editing" workflow instead.

**How much text should a tracked change cover?**
Only the text that actually changes. The skill names this principle "Minimal, Precise Edits" and gives two reasons: repeated unchanged text makes the edits harder to review, and it appears unprofessional.

**How is a replacement laid out?**
It is broken into four parts: [unchanged text] + [deletion] + [insertion] + [unchanged text].

**What happens to the text that stays the same?**
It keeps the RSID of its original run. A run is a `<w:r>` element, and in the skill's example the RSID appears as the run's `w:rsidR` attribute. Claude is told to extract the original `<w:r>` element and reuse it. A preserved run looks like this:

```xml
<w:r w:rsidR="00AB12CD"><w:t>The term is </w:t></w:r>
```

**What separates a good edit from a bad one?**
The skill illustrates it by changing "30 days" to "60 days". In the version labeled good, "30" alone is deleted, "60" alone is inserted, and the runs before and after retain their `w:rsidR` attribute. In the version labeled bad, the entire sentence "The term is 30 days." is deleted and "The term is 60 days." is inserted in its place.